**A 30-second idle limit that had no effect**

Wanting frozen replies dropped after half a minute, a platform engineer named Dmitri set the idle limit in his TypeScript Agent SDK app to `"30000"`. A stalled response still took five minutes to be aborted.

The variable involved, `CLAUDE_STREAM_IDLE_TIMEOUT_MS`, belongs to Claude Code's stream watchdog, which aborts a request once headers have arrived and the body stops streaming. It defaults to `300000` and is clamped to that minimum. Dmitri's smaller number was treated as `300000`. The value can only move upward, as in this `query()` option:

```typescript
options: {
  env: { ...process.env, CLAUDE_STREAM_IDLE_TIMEOUT_MS: "600000" },
}
```

Raising it has a side effect on Claude Code v2.1.257 or later. While the stream watchdog is on, the default for the subagent stall watchdog, `CLAUDE_ASYNC_AGENT_STALL_TIMEOUT_MS`, is this value plus 5 minutes.